A librarian's cataloguing script in Python currently dumps each response object to the terminal, and the useful lines are buried. The goal is three kinds of output: Claude's notes, the tools it calls and its answer. With the Messages API request set to `thinking={"type": "adaptive", "display": "updates"}` and `betas=["thinking-display-updates-2026-08-18"]` (the setting is in beta) on a supported model such as `claude-opus-5-5`, those notes are progress updates, carried in thinking blocks. Loop over `response.content` and match on `block.type`. The guard `if block.thinking` passes over empty reasoning blocks, `block.name` gives the tool's name, and `block.text` covers answers and any short remarks written as text.

```python
for block in response.content:
    match block.type:
        case "thinking" if block.thinking:
            print(f"Update: {block.thinking}")
        case "tool_use":
            print(f"Tool call: {block.name}")
        case "text":
            print(block.text)
```